The combined tasting summary on a craft-beer review site looks wrong, and its developer wants to see what each helper handed back and how the pieces were merged. She logs every event and finds neither.

Her agent uses dynamic workflows (beta) in Claude Managed Agents: it writes a workflow, a program that runs many agents in session threads and combines what they return. Three things aren't visible to the client:

- the workflow's code
- the tool calls the agent makes to start and manage workflow runs
- the result each thread returns to the workflow

More logging won't surface them. For the merging logic there is a way around: she can ask the agent for the workflow. For state and progress, the session's event stream carries events such as `workflow_run.created`, `workflow_run.phase_started`, `workflow_run.phase_ended` and `workflow_run.status_ended`.